Terabytes of raw footage sit on a storage cluster inside a visual-effects studio's VPC. An agent that renames, sorts and checks shots should run its commands next to that cluster, because copying the files elsewhere would take days.

A self-hosted sandbox in Claude Managed Agents (beta) puts tool execution in your own infrastructure or VPC, while the agent loop runs on Anthropic's orchestration layer. The setup uses this config:

```
config: {type: "self_hosted"}
```

It also needs `ANTHROPIC_ENVIRONMENT_KEY` and a worker, started with the SDK's `EnvironmentWorker.run()` or from the shell:

```
ant beta:worker poll
```

Two features work differently here. Memory stores, which give agents memory across sessions, function by having the SDK worker sync a local copy. Vault credentials of type `environment_variable` do not fit self-hosted sandboxes, so a secret is kept host-side through a custom tool.